A Claude Code mod can be active even when its pane or band isn't in front of you. Mods are plugins whose event handlers, called hooks, run inside Claude Code. If you drive a session from claude.ai or the mobile app through Remote Control, look at the terminal on your own machine: that is where the drawing appears, and the session there is where the hooks run. If hooks fire but no drawing shows at all, that is the expected behavior of `claude -p` and the Agent SDK.